The design team at a real estate firm has replaced the standard meeting screen in its Mac app with one in the firm's own style. Rafael, who handles quality checks, ran all his earlier tests on the standard screen, and he wonders whether those results are enough.

According to the Zoom plugin in Anthropic's knowledge-work-plugins repository, they cover only one of two cases. A guardrail in its macOS Meeting SDK Join/Start Pattern example says, "Validate delegate callbacks under both default and custom UI." Delegate callbacks are the calls that the SDK makes to the delegates an app registers, and the same example has the app register its required meeting delegates before user interaction when joining. Rafael therefore checks those callbacks twice: once under the default UI, and again under the firm's custom UI.